**Q: Are redesigned Claude projects meant for bigger multi-step jobs, with context shared between the threads? That's how I understood them.**

That's right on both counts. Anthropic designed the projects, released in beta in Claude Code on September 17, 2026, for long-running or agentic workflows, which it defines as work that takes longer than one reply and has more than one part. Threads, the sessions that do a project's work, are linked by a shared memory: every thread adds to it and draws from it. According to Anthropic, this shared memory reduces the need for complex prompt engineering.